**Does a Research run count fully against its project?**

*I believed that everything in a project chat gets charged to that project in reporting, including claude.ai Research runs. The unattributed row seems to grow when people use Research, though. Was I wrong?*

Partly. The Usage and Cost Analytics API puts a portion of each claude.ai Research run's cost in a row with no project ID. The messages of the chat itself are still counted under the chat's project. A project's row therefore includes those messages but not the full cost of the Research run. When the report is grouped by both project and project tag, the row without a project ID has no tag value either. These reports are in beta and use the header `analytics-usage-cost-2026-08-24`.